**What am I supposed to put in `version` when attaching my custom skill to a Claude Managed Agents agent? I left it out and I'm not sure that's allowed.**

Leaving it out is fine. The `version` field of a skill reference is optional, on custom and Anthropic skills alike, and it defaults to `"latest"`. The other accepted value is a specific version number. To see which versions your custom skill has, call List Versions in the Skills API:

```
GET /v1/skills/{id}/versions
```

This Python SDK example writes the default explicitly:

```python
agent = client.beta.agents.create(
    name="Report Agent",
    model="claude-opus-5-6",
    system="You write weekly reports.",
    skills=[{"type": "custom", "skill_id": "skill_abc123", "version": "latest"}],
)
```

Swap `"latest"` for a number from that list when the agent should use one particular version.